**I'm building a cost forecast for our Claude API usage and plugged in one flat discount for cached prompts across every model we run. A colleague says that's wrong. Is it?**

Your colleague is right. A cache read, meaning the reuse of prompt content that prompt caching stored on an earlier request, is priced differently depending on the model. No single discount figure holds for all models on the Claude API, so the forecast needs a separate cache read price for each model you use.

Two other rules belong in the calculation. The first request is charged at full cost, and on subsequent requests the cheaper rate applies only to the cached portion of the prompt.